A drone pilot asks a pre-flight checklist app whether it is a good day to fly. Claude Opus 5.6 requests the app's `get_weather` tool but leaves out `location`, which the tool requires. The app's code spots the gap and ends the chat with "Something went wrong."

Ending the chat gives up too early. On the Claude Messages API, code that finds an invalid tool call, such as one missing a required parameter, should report the problem back. It does so in a `tool_result` block, the block that answers a `tool_use` request, stating the error and setting `"is_error": true`. Claude can then try the call again with corrections.

```json
{
  "role": "user",
  "content": [
    {
      "type": "tool_result",
      "tool_use_id": "toolu_01A09q90qw90lq917835lq9",
      "content": "Missing required parameter: location",
      "is_error": true
    }
  ]
}
```

This `user` message goes after an `assistant` message holding the response's `content`, unchanged.